# On-call runbook: a nightly Managed Agents job has stopped

Use this runbook when a nightly report job on Claude Managed Agents (beta, header `managed-agents-2026-04-01`) has emitted `session.status_idle`. That event means the agent has stopped and is waiting for input.

**Step 1. Read the cause.** Find `stop_reason.type` on the idle event. Its value is `end_turn`, `requires_action`, or `budget_reached`.

**Step 2. If it is `end_turn`,** ask whether a teammate interrupted the session. This one value is reported both when the agent completed its turn and when it was interrupted. The remedy is the same for both: when there is more to do, send a `user.message` event, the event type that also started the job.

**Step 3. If it is `requires_action`,** at least one tool call needs an answer, such as a custom tool result or a confirmation. Answer every blocking call.

**Step 4. If it is `budget_reached`,** the session's tracked list cost has reached its budget. Sending "please continue" as a `user.message` will not help, because no event resumes a session in this state. Choose one of two fixes:

- Change the budget to a value above the list cost consumed so far. The amount is in cents, so "500" is $5. A session that has consumed $5 needs a value higher than "500".
- Remove the budget.

The paused work then restarts automatically, with no follow-up event from you.

**Step 5. Verify the restart.** When budget-paused work resumes, the session emits one `workflow_run.status_running` event for every workflow run that the budget paused. Compare those events with the runs you expect. A missing event may belong to a run that an interrupt paused, since such a run remains paused after the budget changes.